Session status in Claude Managed Agents (beta) responds differently to running and paused workflow runs. A workflow run executes a program that the agent wrote to coordinate many agents in session threads. While it runs, expect the status to remain `running`, including stretches when no thread is working. A paused run doesn't hold the status at `running`, so the session can become `idle` although the run is still open. One case is the budget, where the idle carries `budget_reached`. The work stays unfinished until the run ends.